Priya, a backend engineer, enabled a Claude Code plugin for database migrations months ago and calls on it perhaps once a fortnight. She assumes it costs her nothing on the days she leaves it alone. That assumption can be wrong: an enabled Claude Code plugin can add tokens to every session, including sessions that never use it, and those tokens count against her usage.

The recurring part is called the always-on cost. It comes from the names and descriptions of the plugin's skills, agents and commands, which are added to each session where the plugin is enabled. To find the figure, she runs this in her shell, substituting the plugin's name:

```bash
claude plugin details formatter
```

Because Priya uses the plugin but doesn't maintain it, her options for dropping that cost are to disable or uninstall it.